**Watching a run as it happens**

A developer who wants to see each event, tool call, and token count of a Claude Managed Agents run in real time can do so without writing a streaming loop. Substituting the session's ID into `https://platform.claude.com/sessions/{session_id}` gives the address of its trace. The same live view is reached by opening the session in the Console under Sessions.